**Which Claude iOS app fits an organization that uses Microsoft Intune**

An organization on a Claude Enterprise plan that manages mobile devices through Microsoft Intune can give employees a managed version of Claude for iOS, even when those employees use their own iPhones and iPads for work. Employees browsing the App Store will find both the standard Claude app and a separate one listed as "Claude Intune". The second listing is the managed app, and its product name is Claude for Intune.